**Code review: a release script for a custom Agent Skill (Claude API, Python SDK)**

An Agent Skill is a folder of instructions, scripts and resources, with a `SKILL.md` file at its top. The pull request under review edits one script in the `financial_skill` folder, uploads only that script as the update, and leaves production requests on `"version": "latest"`.

**Comment 1: upload every file.** Changing a custom Skill's files means creating a new version, and a version is a full snapshot rather than a delta. Files left out of the upload are not inherited from the previous version. Send the whole directory with `files_from_dir`.

**Comment 2: do not rename.** The diff also changes `name` in `SKILL.md`. Revert that line, because the new version's `name` has to match the name that the Skill already has.

**Comment 3: pin production.** The value `"latest"` always resolves to the most recent version, so an upload by anyone in the workspace immediately changes what production runs. The API generates an ID for each custom version, shaped like `skver_01AbCdEfGhIjKlMnOpQrStUv`. Pass the `id` from the create response instead.

Suggested revision:

```python
import anthropic
from anthropic.lib import files_from_dir

client = anthropic.Anthropic()

new_version = client.skills.versions.create(
    skill_id="skill_01AbCdEfGhIjKlMnOpQrStUv",
    files=files_from_dir("financial_skill"),
)

response = client.messages.create(
    model="claude-opus-5-6",
    max_tokens=4096,
    container={
        "skills": [
            {
                "type": "custom",
                "skill_id": "skill_01AbCdEfGhIjKlMnOpQrStUv",
                "version": new_version.id,
            }
        ]
    },
    messages=[{"role": "user", "content": "Use updated Skill"}],
    tools=[{"type": "code_execution_20250825", "name": "code_execution"}],
)
```

The `tools` entry must stay, since Skills run through the code execution tool in the Messages API.